**`POST /tasks` in the Asana REST API**

`POST /tasks` creates an Asana task. The body `data` object must contain `workspace`, `projects` or `parent`. Beyond that requirement it can carry any of `name`, `notes` or `html_notes`, `assignee`, `due_on` or `due_at`, `start_on`, `followers` and `custom_fields`. The asana-api skill's endpoint reference, in the asana plugin of anthropics/claude-tag-plugins, gives this list.

```
requires: workspace OR projects OR parent
any of:   name, notes/html_notes, assignee, due_on/due_at,
          start_on, followers, custom_fields
```